**The `effort` option in the Python Claude Agent SDK**

`effort` is a field on `ClaudeAgentOptions` that controls thinking depth, meaning how deeply Claude reasons. The Python Claude Agent SDK added it in version 0.1.36, the same release that introduced the `thinking` field. At its introduction, `effort` supported four string values: `"low"`, `"medium"`, `"high"` and `"max"`.

```python
options = ClaudeAgentOptions(effort="high")
```